**One value to leave out of your launcher's logs**

While debugging a sandbox launcher for self-hosted Claude Managed Agents (beta), it is tempting to print each claimed work item. A work item can hold a credential that Anthropic issued for that session, and that credential should never reach a log. It also should not be shared with sandboxes that serve other sessions. The worker depends on it twice: to authenticate while running the session, and to mount memory stores. You will find it in the work item's `secret` field, spelled `Secret` in C# and Go.